**Handling refusals while turns resume automatically**

An app on the Anthropic Python SDK may want both automatic continuation of cut-off turns and a fallback when a model refuses. Stacking the two middlewares is not an option, since `BetaRefusalFallbackMiddleware` does not work together with `BetaAutoResumeMiddleware`.

The route that remains is on the request itself: keep the auto-resume middleware and set the `fallbacks` parameter, provided it is available for that request. Expect no fallback attempt in a turn after it has been resumed.